Claiming the Claude API credits included with Max, Ultra, and Team plans takes two roles at once. On the Claude plan, the person must be the subscriber (Max or Ultra) or a Primary Owner or Owner (Team). In the Claude Console organization, the person must hold the Admin or Billing role. Anyone without a Console organization can create one at platform.claude.com beforehand or during the claim flow.